The SMS chatbot in the Claude Cookbook "Tool choice" notebook (published May 15, 2024) dispatches Claude API tool calls in Python. It checks that `response.stop_reason` is `"tool_use"`, takes the last content block, confirms its type, and runs the function matching the block's `.name` with arguments from `.input`. An unknown tool name reaches a fallback branch. The model, Claude Haiku 5.5, may return thinking blocks before the `tool_use` block, so blocks should be read by type rather than by position.

```python
if response.stop_reason == "tool_use":
    last_content_block = response.content[-1]
    if last_content_block.type == "tool_use":
        tool_name = last_content_block.name
        tool_inputs = last_content_block.input
        if tool_name == "send_text_to_user":
            send_text_to_user(tool_inputs["text"])
        elif tool_name == "get_customer_info":
            print(get_customer_info(tool_inputs["username"]))
        else:
            print("Oh dear, that tool doesn't exist!")
```